A Swift app that already uses Apple's on-device model through `LanguageModelSession` can reach Claude with that same API. Claude runs server-side and appears in Apple's Foundation Models framework as a `LanguageModel`. The supported systems are iOS 27, macOS 27, visionOS 27, and watchOS 27 (beta). The integration comes from a Swift package that Anthropic released as a beta.